Homeowners who message a roofing contractor want to know about shingle types, wander into unrelated chat, and eventually ask what a new roof would cost. The contractor's developer wants one assistant for all of this and is looking for a worked example to adapt.

Anthropic's "Customer support agent" use-case guide for Claude Platform builds a chatbot of that shape. Claude does three jobs in it: answering product questions, staying on topic, and generating quotes through tool use. Tool use here means that Claude sends a request to a quote generation API with the details collected from the customer, receives the response, and presents the quote in natural language.

The worked example is car insurance. The roofing developer can follow the same three jobs, swapping in roofing materials as the product information, roofing as the permitted topic, and the contractor's estimator as the quote API.